An IT administrator at a design studio, Mei, notices that a colleague installed a local Model Context Protocol (MCP) server from a package whose name differs by one letter from the intended one. She wonders how an MCP client could check a program before launching it.

That question falls under supply chain and provenance, an area covered by the MCP Security Interest Group. It concerns the integrity of locally executed server binaries and packages, with risks such as typosquatting (look-alike package names), unpinned dependencies and unsigned artifacts, and it asks how clients can verify what they spawn. The group's discussion agenda lists an open item, "Supply-chain integrity: protocol, registry, or companion standard". Mei can share her case in the `#security-ig` channel on the MCP Contributors Discord, which is open to anyone.